**No NuGet or Gradle variable from `windowsProfileReadEnv`**

`windowsProfileReadEnv`, which in the Anthropic Sandbox Runtime's Windows alpha returns environment variables that point sandboxed tools at the user's configuration, has nothing for NuGet or Gradle. No variable names NuGet's user file, so the user passes `--configfile` or keeps a `NuGet.Config` in or above the project. No variable names `gradle.properties` either, and `GRADLE_USER_HOME` would also move Gradle's caches, so properties are supplied as `ORG_GRADLE_PROJECT_<name>` or with `-P`.